The ceiling on a fix's gain, when hill-climbing a Claude-powered app on a fixed eval, equals what the affected cases currently lose. Working it out takes two quantities: how many cases show the targeted failure behavior, and how much of the target metric the behavior costs across them. A perfect fix recovers that loss and nothing beyond it. Comparing the ceiling with the eval's noise floor, the score movement that chance produces, shows whether the eval could detect even a full fix.